Lena's Claude Code mod opens a cost-tracking panel at the start of every turn. It shows on her wide monitor but never in her half-screen terminal, though running the mod's slash command there works fine.

This is how panes behave. When the user triggers the opening, for example by running a command or pressing a button, the pane appears at any width. When the mod opens it unprompted, such as from a timer or a `turn.start` hook, Claude Code shows it only if the terminal is at least 144 columns wide. Once the user has opened that same pane themselves, the threshold drops to 110 columns.

The rule stops an unrequested pane from taking over a small screen. A pane left waiting appears when the user opens it or widens the terminal.